**Q: Most developers already have `$GITHUB_TOKEN` exported. Reading that is cleaner than prompting, and no secret lands in my repo, so the Claude plugin directory should be fine with it, right?**

No, the directory flags that pattern. A plugin shouldn't read a credential that's already set in the user's environment and send it to a server, and this applies even when the pattern appears only in a README example. Doing it holds the plugin for a reviewer with the finding **Uses a credential from the user’s machine**. If an HTTP hook is what sends the credential, validation blocks the plugin outright.

Ask for the token through a `userConfig` entry in `plugin.json`, the plugin's manifest. Mark the entry `sensitive: true` and refer to the value as `${user_config.KEY}`.